Speed, accuracy, and versatility in coding tasks were the qualities that decided Gumroad's choice of AI model. CEO Sahil Lavingia stressed that having "virtually no hallucinations" matters when writing code, and he judged only one model "fast and smart enough to assist in writing code more efficiently than a human engineer." That model, according to Anthropic's Gumroad case study, was Claude 3.5 Sonnet. The assessment is Lavingia's own.